Changing the schedule of a Claude Managed Agents scheduled deployment triggers the `deployment.updated` webhook, as do other property changes. When a paused deployment resumes its schedule, the event is `deployment.unpaused`, the counterpart of `deployment.paused`. The rest of a deployment's life in this beta feature maps to three more names: creation to `deployment.created`, archival to `deployment.archived` and permanent removal to `deployment.deleted`.